Docs, templates, code, and to-dos are the subjects named by four tools in the CodeWords plugin for Claude: `consult_docs`, `search_templates`, `run_code`, and `todo_write`. These four fall outside the plugin's three larger groups, which are service tools such as `deploy_service`, workflow tools such as `run_workflow`, and user secret tools such as `get_user_secret`. Counting all groups, the Claude marketplace listing for CodeWords shows 20 tools.